Leila manages a product whose data lives in a database on Render. She wants to ask how many people signed up last week, and she also wonders whether the same assistant could delete a few test rows while it is there.

The first request fits Render's official MCP server and the second does not fit its SQL capability. The server, available in the Claude marketplace as the Render connector, can run SQL against a user's Render Postgres database, but that SQL is read-only. Its tool list includes `query_render_postgres`. A count of sign-ups only reads data, so Leila can ask for it in natural language. Deleting rows changes data, which falls outside read-only SQL, so she will need another way to do that cleanup. The queries are scoped to the Render workspace she chooses.